The `schema_enforcement_failed` stop reason, available on Claude models later than Claude 5.5, is what to look for in the final message of a Claude SDK tool runner (beta) run. It means the response did not match your schema, which is rare. To retry, start a new runner whose messages leave out the failed turn. In Python, where `runner` is the tool runner, the check looks like this:

```python
final_message = runner.until_done()
if final_message.stop_reason == "schema_enforcement_failed":
    print("Start a new runner without this turn")
```